**Q: My client parses every successful MCP tool response as a `CallToolResult`. Is that a safe assumption?**

It isn't safe for Model Context Protocol (MCP) version 2026-07-28. The server's successful response to a `tools/call` request is a `CallToolResultResponse`, and its `result` can be one of two types:

```ts
interface CallToolResultResponse {
  jsonrpc: "2.0";
  id: RequestId;
  result: InputRequiredResult | CallToolResult;
}
```

The envelope always has `jsonrpc: "2.0"`, an `id` and a `result`, but that `result` is either an `InputRequiredResult` or a `CallToolResult`. A client therefore has to be prepared for both shapes. On a `CallToolResult`, the `resultType` string indicates the type of result so that the client can work out how to parse the object.